As one component of adaptive thinking, interleaved thinking (Claude reasoning between tool calls) is enabled in a way that depends on the Claude Platform product:

- **Messages API:** on by default.
- **Managed Agents:** always on, since Managed Agents sets adaptive thinking itself.

Two older models are an exception to the adaptive route. Claude Opus 4.5 and Claude Haiku 4.5 interleave only through extended thinking, which is deprecated, combined with the `interleaved-thinking-2025-05-14` beta.